# Self-test: operating the local MCP tunnel stack

These questions concern the Docker Compose quickstart for MCP tunnels on Claude Platform, a research preview feature through which Claude calls a private MCP server.

**1. How many services does `docker-compose.yaml` define, and what do they share?**

It defines three: `mcp-proxy`, `cloudflared` and the sample MCP server `hello-mcp`. Every one of them has `restart: unless-stopped`.

**2. Which images are pinned by sha256 digest?**

The images for `mcp-proxy` and `cloudflared` are pinned. The sample server uses the tag `python:3.13-slim`.

**3. In this definition, why does `localhost:8080` lead to the proxy?**

```yaml
cloudflared:
  image: cloudflare/cloudflared@sha256:0e56c13c7058fcef9c4f0e7d83372f82330548dbf8f8b366f3d8b506526d93b2
  command: tunnel --no-autoupdate run --url http://localhost:8080
  environment:
    - TUNNEL_TOKEN
  network_mode: "service:mcp-proxy"
  restart: unless-stopped
```

The `network_mode: "service:mcp-proxy"` line makes that address reach the proxy container. The tunnel's token has no value in the file, because `TUNNEL_TOKEN` comes from the environment.

**4. What do the logs of a healthy stack contain?**

The `mcp-proxy` log has a single `route configured` line for the `echo` route. The `cloudflared` log has four lines reading `Registered tunnel connection`.

**5. A log search returns nothing immediately after startup. What is the next move?**

Run the search again. The containers need a few seconds to come up.

**6. Which steps put your own MCP server behind the tunnel?**

First add the server to `docker-compose.yaml`, or run it on the same Docker network. Next give it a route in `config/mcp-proxy.yaml`. Finally run `docker compose restart mcp-proxy`.